Budgeting for a building-code review tool means pricing one mid-chat adjustment on a very long conversation. The answer depends on whether the adjustment preserves the prompt cache, the stored input that a Messages API request reads rather than rewrites.

Anthropic's October 2026 test priced the prompt side of one request on a cached 101,000-token conversation (5-minute cache, list prices, USD):

| Change | Claude Fable 5.1 | Claude Opus 5.5 | Claude Sonnet 5.5 |
| --- | --- | --- | --- |
| System prompt edit | $1.26 | $0.50 | $0.25 |
| Mid-conversation system message | $0.026 | $0.020 | $0.010 |
| Top-level effort change | $1.02 | $0.41 | $0.20 |
| Per-message effort change | $0.025 | $0.020 | $0.010 |

New instructions should go in a system message, and effort should change per message. The system prompt edit can also get a 400 error when an earlier thinking block is sent back.